**My MCP server asks the client's model for completions. Is there a way to let that model use tools too, so the server can act like an agent?**

Yes, that was the purpose of the Model Context Protocol proposal SEP-1577 (created 2025-09-30). It introduced two params on the `sampling/createMessage` request, the call a server uses to get a completion through the client. `tools` carries tool definitions with JSON schemas, and `toolChoice` governs tool selection:

```typescript
tools?: Tool[]
toolChoice?: ToolChoice
```

With them, a server can run its own agentic loop while spending the client's tokens, and the user still supervises what happens. The client has to declare the `sampling.tools` capability for these params to be accepted. SEP-1577 records the design as accepted, so check the current MCP specification for binding requirements.